One scheduling add-on at a waste-collection company was once given its own company-wide availability. Since then, a cron job has copied the collection's default onto it so that the two match.

The job can go. In the Plugins API for Claude Enterprise organizations, writing the `organization` installation setting stops a plugin from inheriting its marketplace's default, even when the values are equal. Removing that setting restores inheritance:

```
DELETE /v1/organizations/plugins/plugin_01Hq3vX8kZcN2mB7pR4tY9wL/installation_settings/organization
```

The call needs an Enterprise Admin API key with `write:plugins` and applies to organization-owned plugins. Afterwards `organization_installation_preference_inherited` is `true`, and the plugin tracks the marketplace default through later changes too. Settings held by individual groups are untouched. Sending the request for a plugin that already inherits the default returns `404`, because it holds no organization-wide setting to remove.